**The `allowRead` sandbox setting in Claude Code**

`allowRead` is a sandbox filesystem setting that Claude Code added in version 2.1.77 on March 17, 2026. It works together with `denyRead`, which marks regions of the filesystem where read access is denied. Inside such a region, `allowRead` re-allows read access, which makes it an exception to the broader denial.